A neighborhood tool-lending service asked Anthropic last week to enable registration through one of its Claude connectors, and now wants to send in another while that request is still pending.

It usually has to wait. A review of sign-up from your connector, part of the Signing in with Claude beta, is normally requested when no other review is open, and an earlier connector request counts as one. Two settings of the OAuth app in the Claude Console matter as well: the status should be **Active**, and **Who can link** should read **Any Claude user**. An app in **Testing** is published for review first, and an app limited to its organization is opened to other people first.

The Claude sign-in button must also be shown to everyone, since borrowers who sign up through the **Continue with Claude** dialog box need it to sign in again.